**How many notebooks are in the Claude Cookbook's agent SDK series, and in what order?**

Three, as of September 12, 2025, numbered from 00 to 02. All of them build agents with the SDK that the notebooks call the Claude Code SDK.

- **Notebook 00, Research Agent:** a simple research agent.
- **Notebook 01, Chief of Staff:** multi-agent orchestration.
- **Notebook 02, Observability Agent:** integration with external systems through the Model Context Protocol (MCP), an open-source standard for AI-tool integrations.

The order follows a growing reach. The research agent was limited to searching the internet, and the Chief of Staff agent to its own filesystem, while the third connects to Git and GitHub. Notebook 02 said it concluded the series "for now."